**Successes, errors and traffic: what an `ant` command can print**

A command in `ant`, the Anthropic CLI for the Claude API, can show three kinds of output, and separate global flags govern each.

*Successful responses.* `--format` chooses the presentation from seven values: `auto`, `json`, `jsonl`, `yaml`, `pretty`, `raw` and `explore`, the last being an interactive terminal interface. The default, `auto`, gives indented JSON. `--transform` narrows the response with a GJSON path, a query expression that selects part of a JSON document. When the selection is a string, `-r` (`--raw-output`) drops the surrounding quotes as jq would, and so `--transform` plus `-r` is the combination for obtaining one scalar value.

*Error responses.* These are shaped by two parallel flags, `--format-error` and `--transform-error`, which behave like `--format` and `--transform`. From `ant` 2.7.0 onward, `-r` extends to this side as well and unquotes a string picked by `--transform-error`.

```sh
ant beta:agents retrieve --agent-id agent_01... --format json --format-error yaml
```

This command prints the agent (a beta resource) as JSON if the call succeeds, and prints the error as YAML if it fails.

*HTTP traffic.* `--debug` writes the requests and responses themselves to stderr. Its redaction is narrow: a fixed list of request headers is masked, including `Authorization`, `X-Api-Key`, `Cookie` and a few others. The rest appears in full. That covers request and response bodies, which may hold prompts, uploaded files or vault secrets; all response headers; and any request header outside the list, such as a token supplied through `ANTHROPIC_CUSTOM_HEADERS`. Debug output should therefore be read through before it is shared.